An IT administrator is preparing the Zoom plugin for Claude for a colleague and has to decide how the connection to Zoom will prove who is calling.

The plugin, a partner-built entry in the anthropics/knowledge-work-plugins repository, bundles connectors to Zoom's MCP servers (MCP is the Model Context Protocol, which standardizes how AI systems connect to external tools and data). Its zoom-mcp skill names User OAuth as the primary documented authentication path and as the expected auth model for those bundled servers. The plugin's README asks for bearer tokens to be exported, before the bundled servers are used, for the Zoom surfaces Claude should use. Two of its lines show a user OAuth access token as the placeholder:

```bash
export ZOOM_MCP_ACCESS_TOKEN="your_zoom_user_oauth_access_token"
export ZOOM_WHITEBOARD_MCP_ACCESS_TOKEN="your_zoom_user_oauth_access_token"
```

The administrator plans the setup around User OAuth.